**No valid setup token exists for our MCP tunnel anymore, so I count us as a "no setup token" install when picking images for the intercepting proxy. Right?**

Revoking the token doesn't move you into that group. What matters is who created the running install's certificate authority (CA). If the setup component of your Claude Enterprise MCP tunnel created it, pick images as though you still had a setup token, because a later setup run can fail without the forward proxy's CA.

In practice, add the forward proxy's CA to `tunnel-gateway` if the tunnel client is exempt from inspection, and to both `tunnel-gateway` and `tunnel-client` if all connections are inspected. The smaller set of images is for installs that use their own certificates and no setup token.